An effort-only system message in the Claude Messages API is a mid-conversation `role: "system"` entry whose content is empty and which does nothing except set the effort level. It renders nothing at its position in the conversation. Its placement rules are looser than those for system messages carrying content: it may be the first entry in `messages`, and it may follow any turn. One limit remains, which is that it goes after everything already sent. Mid-conversation system messages are available on select Claude models.